A founder of a meal-kit startup keeps a list of rival companies, but he suspects that some of them no longer advertise at all. He wants to know who is running ads in his corner of the market today, and he wants to see everything those brands are showing publicly.

The AdWhispr Ads plugin for Claude addresses both questions through its research features. It ingests, meaning it takes in, any brand's entire public ad library from Meta and TikTok. According to its marketplace listing, it also finds verified competitors that are actually running ads in the user's niche right now. The founder could ask Claude for competitors in meal kits, then pull in each brand's public Meta and TikTok ad library. The plugin's tools include `find_competitors` and `get_brand_ads`.